**Two email problems with risk detection on our self-hosted Managed Agents server: one alert that was due never came, and the ones that do arrive have no link back to the console. Same cause?**

They have separate fixes.

For the missing email, send a test email from the server, and then search the server log for two strings: `risk detection email` and `refused some addresses`. An email about flagged sessions counts as due only when a daily check found new high-risk ones.

For the missing link, set `console.url` in the server's settings and apply the change. The value must be an `https` address containing only the scheme, host, and port, with no path.